A 30% drop in memory use, an early result, lets Optiver fit more runs on the machines it already has. The saving came from Claude, which takes a goal set by engineers and then measures, traces and fixes inefficiencies on its own with the trading firm's internal profiling tools. The memory-hungry runs in question feed historical market data through a trading model to show how it would have performed, a practice called backtesting.